A single field, `refresh_token`, separates the two Zoom token responses shown in the Authentication Guide of the Zoom plugin for Claude. It appears when an app exchanges an authorization code in User OAuth 2.0:

```json
{
  "access_token": "eyJhbGciOiJIUzI1NiJ9...",
  "token_type": "bearer",
  "refresh_token": "eyJhbGciOiJIUzI1NiJ9...",
  "expires_in": 3600,
  "scope": "meeting:read meeting:write user:read"
}
```

Take it away and what remains is the access token, the "bearer" type, a 3600-second lifetime and the space-separated scope list, which together make up the guide's example response for Server-to-Server OAuth.